**One team's experiments broke another team's stable endpoint**

*Odd one. Our research group ran a script that tried lots of generated JSON output schemas with Claude structured outputs. Right after, production, which has used one unchanged schema for ages, got `schema_compilation_rate_limit_exceeded`. Coincidence?*

The two are plausibly connected. The share of compile time belongs to the organization, and sending many different schemas is one way to use it up. Once it's spent, even a schema that was compiled before can fail with that 429 `rate_limit_error`. You can retry later, or have the script send fewer different schemas.

A 529 `overloaded_error` means the API is busy compiling schemas, so retry later. On Amazon Bedrock and Claude Models on Google Cloud (Google managed), the spent-share case also shows up as a 529 error.